`claude_insights_report_template_updated` is the Claude Compliance API activity (from `GET /v1/compliance/activities`) recorded when an organization admin saves changes to one of the organization's Smart Reports templates, the templates from which aggregate usage reports are started. It carries `template_id`, such as "itpl_01HX...", and a required number called `version`. That number is the template's version after the save. A template's first save is version 1, and every later save adds one.